**Domain filters and permission policies as updatable tool settings**

Domain filters are per-tool web settings in Claude Managed Agents (beta), expressed through `allowed_domains` and `blocked_domains`. Along with permission policies, they are among the things that an update to a session's `agent.tools` can alter after the session has begun. Once updated, the two domain lists govern the rest of that session. They are not written back to the underlying agent, because session updates are session-local. As with any agent update on a session, the status must be `idle` and no workflow run may be open.